After years as a restaurant manager, Tomas believes staff scheduling is broken and wants to start a company around it. When a friend asks who suffers most from the problem, he has only a vague answer.

Anthropic's Founder's Playbook says the first job for a founder at the Idea stage, its research phase before any building, is to sharpen such a belief until it can be tested. It calls Claude particularly useful for forcing specificity on four questions: who exactly has the problem, how often, how severely, and what they currently do about it.

The guide sets a firm bar: a problem statement that can't answer those questions precisely isn't ready to validate. Its exercise for Tomas is to work with Claude on his statement until it becomes a testable hypothesis, and then ask Claude to argue against it.